**Signeasy (Claude plugin)**

Signeasy is a plugin in the Claude marketplace, listed at claude.com/marketplace/plugins/signeasy. Its tagline is "Track contract status, activity, and signers". According to the listing, a user can check the status of contracts, their recent activity and the progress of signers by asking in natural language. The page carries an "Add to Claude" button and a list of the plugin's tools.